After a reconnect, a Claude Managed Agents event that was already read from history should be skipped when it shows up on the live stream. One line in Java both tests for this and records new IDs, because adding a duplicate to a set returns false:

```java
Optional<Map<String, JsonValue>> obj = event._json().orElseThrow().asObject();
String id = obj.orElseThrow().get("id").asStringOrThrow();
if (!seenEventIds.add(id)) continue;
```

The check sits at the top of the live loop. It works only if every past event's ID, listed with `client.beta().sessions().events().list(session.id()).autoPager()` in the Anthropic Java SDK, was added beforehand. The collection that holds them is `seenEventIds`, created with `new HashSet<String>()`.